Managing numerous analyses for multiple research groups is the work of core facility managers, while bioinformaticians need to batch process many samples efficiently. Lab-based research scientists want an intuitive way to run standard pipelines on the single cell data they generate, and computational biologists want more streamlined cloud-based single cell workflows. All four roles are the intended audience of the 10x Genomics integration, available as an extension in the Claude Desktop App.